**Startup error or clamped timeout**

An oversized timeout has two possible outcomes on a Claude Code self-hosted runner, the process that executes cloud sessions on your hosts in the public beta for Team and Enterprise plans. The runner may stop with an error during startup, or it may accept the value and hold it to the timer ceiling of about 24.85 days. The surface that carried the value decides which happens. Clamping is the behavior of environment variables such as `SELF_HOSTED_RUNNER_STARTUP_TIMEOUT_MS`. The startup failure is the behavior of CLI flags such as `--startup-timeout-min`, whose maximum is 10080 minutes.